**Q: A member's spend on Claude usage credits ended up a bit above the limit I set. Is that a billing bug?**

No, a small overage is possible by design on Team and seat-based Enterprise plans. The spend limit on usage credits (paid usage beyond a seat's included allowance) is checked before a request or message is allowed through. Token consumption, however, is calculated only after the request has been processed.

So a member who is still under the limit can send one request whose cost carries them past it. After that happens, any further requests are blocked.